**We already have a CA certificate registered on a tunnel. I figure I can import it into Terraform using just the certificate ID, correct?**

Import is supported, but the certificate ID alone is not the right form. For the `anthropic_beta_tunnel_certificate` resource in the Anthropic Terraform provider, the import ID joins the tunnel ID and the certificate ID with a slash, as `<tunnel_id>/<certificate_id>`. With the `terraform import` command it looks like this:

```shell
terraform import anthropic_beta_tunnel_certificate.example_beta_tunnel_certificate '<tunnel_id>/<certificate_id>'
```

Tunnel IDs take the form `tnl_...`, and certificate IDs are prefixed with `tcrt_`.